**The `rbac_group_` ID as an installation target**

An `rbac_group_` ID identifies a group in a Claude Enterprise organization, and the Plugins API accepts it as the `{target}` of an installation setting. That is how a pilot rollout is built:

```http
GET /v1/organizations/rbac_groups
POST /v1/organizations/plugins/{plugin_id}/installation_settings/{target}
```

The first call finds the group's ID and needs the `read:rbac_groups` scope. The second, which needs `write:plugins`, gives the group a setting of its own, for example `auto_install`. As long as the organization-wide value is `not_available`, the plugin reaches that group's members and nobody else.